**Auditability in the email agent demo's UI state design**

Auditability is one of ten benefits listed in the UI State and Components Specification, a design for the email agent demo in the `anthropics/claude-agent-sdk-demos` repository. It rests on one property: all changes to UI state are logged. UI state is the persistent, structured data, such as expenses, packages or tasks, that the agent's actions and listeners update and that React components render in the chat interface.